Skills and Model Context Protocol (MCP) are compared side by side in Anthropic's article "Extending Claude's capabilities with skills and MCP servers" (December 19, 2025). A skill is defined as procedural knowledge: it teaches Claude how to do something and is best for workflows, standards and methodology. MCP is defined as tool connectivity: it gives Claude access to something and is best for data access, API calls and external actions.